A design system, a company's reusable record of its colors, type and components, isn't required for Claude to produce a good deck or screen. A prompt with no setup is enough for that. Without one, however, Claude hasn't seen the brand and falls back on its own defaults, so the result doesn't look like the company. Design systems are offered in beta on Pro, Max, Ultra, Team and Enterprise plans, and not on the Free plan.